**Stage 1 and stage 2 of the attack-surface-analysis pipeline compared**

The attack-surface-analysis skill in Anthropic's Claude Security plugin for Claude Code runs as a pipeline, and its first two stages answer different questions.

| | Stage 1: Default Attack Surface Reduction | Stage 2 |
|---|---|---|
| Job | Gates what the default configuration reaches | Produces the reachability inventory |
| Relation to configuration | Tied to the default configuration | Configuration-independent |
| Code of interest | Reachable by default and unused by default functionality | Reachable pre-authentication, 0-click, or before a required protocol state transition |
| Code that is used, intended and cannot be gated | Left to stage 2 | Included in the map |

A gate is a patch that reduces what is reachable while a fresh default install behaves identically. The term 0-click means that reaching the code requires no victim action.

**From stage 1 to stage 2.** Stage 1 ends by writing `handoff.md`, following the specification in SKILL.md. The file carries the pin (the reference from the starting instructions that every reachability claim is relative to), the entry points, and what the default configuration actually enables. It also gives the confirmed candidates one line each with their axis movement, meaning how far a gate shifts the code, for example from pre-authentication to post-authentication. The gates, `regression.patch`, summary numbers and open items complete it.

**From stage 2 back to stage 1.** The two stages compose. Stage 2 marks certain unintended-early findings as candidates for gating in stage 1, namely those that meet two conditions: they are reachable in the default configuration, and default functionality does not use them.